Anyone able to load a webpage can read its code and lift out a credential embedded there. Once copied, that credential can be used for anything it allows. Consider a team dashboard written in TypeScript that sends prompts to Claude: every person who opens it could take the API key if the requests were made in the browser. Being an internal tool does not change the recommendation. Requests to the Claude API, including those made with the Anthropic TypeScript SDK (`@anthropic-ai/sdk`), belong on your own back end.